A team lead is writing a short note for colleagues about which Claude Code plugins to try for Python work. For the type-checking entry, she wants a figure showing how widely the plugin has been picked up.

The number she can cite comes from the Claude marketplace. The listing for Pyright LSP, the plugin described there as a "Python language server (Pyright) for type checking and code intelligence", showed 109,778 installs. To be accurate, her note should call the figure an install count and attribute it to the listing as it stood when read. She can add one line on what the plugin does: it integrates Microsoft's Pyright static type checker into Claude Code and supports both `.py` files and `.pyi` stub files.